An agent's script runs in a cloud sandbox, calls the Claude API, and has its request refused. When that sandbox uses `limited` networking in Claude Managed Agents (a beta feature, header `managed-agents-2026-04-01`), the cause may be the Claude API restrictions on limited sandboxes, which turn away some calls because they come from such a sandbox. The remedy is relocation: make the same call from somewhere outside the sandbox.